Kenji's Claude Code plugin for reviewing database migrations works on his laptop, and he is about to give it to other people for the first time. He wants a list of what to check so it works for them too.

Before a first release, a plugin author goes through six steps:

1. Pick a permanent name.
2. Decide how versions will be handled.
3. Validate the plugin with `claude plugin validate --strict ./your-plugin` (without `--strict` if `version` is omitted).
4. Install it from a local marketplace, a plugin catalog on his own machine.
5. Fill in the metadata users see.
6. Run the eval suite with `claude plugin eval`, if one exists.

Later releases need a shorter routine. Each time, Kenji checks the version, validates the plugin, and confirms that the new version loads.